Tide and swell summaries for a surf school must be ready before the first lesson, so the developer has an agent kick off on a timer. That arrangement was designed on hosted Claude Managed Agents, and the plan is to recreate it unchanged on a self-hosted server.

Scheduled deployments exist on a self-hosted server, but they carry extra limits compared with the hosted service. The differences fall in two areas. First, there are limits on what a scheduled deployment can use, so the developer should check everything the summary agent relies on against them before recreating the schedule. Second, runs can be late or skipped, and the developer should learn when that happens. For a summary tied to lesson time, the app shouldn't assume that every run starts on the minute or takes place at all.